# Decision guide: should these instructions become an MCP prompt?

A Model Context Protocol (MCP) server can package instructions as a prompt, a reusable template of messages that clients request. The questions below help a server author decide whether some instructions belong there.

**Must the AI get properly structured instructions on every run?** Prompts are particularly useful for complex workflows with that requirement, because every request draws on the same definition.

**Does only part of the text change between uses?** Prompts are parameterized. The stable wording stays consistent, and variables carry whatever differs. Formatting instructions that apply to many documents fit this pattern, with the document ID as the variable.

**Do the instructions match what the server is for?** A prompt should be relevant to the purpose of the MCP server that defines it. Document formatting suits a server that deals with documents.

**Has the wording been evaluated?** Prompts should be of high quality and well tested. A first draft needs that work before it goes into the server.

## If the answers are yes

In a Python server, the work and the resulting behavior run in this order. Begin by writing the prompt around the server's functionality and evaluating it. Next, define it in the server using the `@mcp.prompt` decorator. From then on, clients can request it at any time. Whatever arguments a client provides become keyword arguments of the prompt function, and the function hands back formatted messages prepared for the AI model.